**Q: Kotlin and PHP for MCP: official? What tier?**

Both are official, and both are Tier 3. The 2026-07-28 Model Context Protocol (MCP) documentation places the PHP SDK (modelcontextprotocol/php-sdk) and the Kotlin SDK (modelcontextprotocol/kotlin-sdk) in that tier, and they are the only two SDKs there. MCP assigns tiers according to feature completeness, protocol support, and maintenance commitment. Like every official MCP SDK, these two can create servers that expose tools, resources, and prompts, and can build clients that connect to any MCP server. To see which protocol revisions each supports, check php.sdk.modelcontextprotocol.io or kotlin.sdk.modelcontextprotocol.io.